Growing the set of tools available to the model during a conversation does not have to cost a Claude API prompt cache hit. The approach is to cache a few tools that are always loaded and let the model discover others as it needs them. Discovered definitions show up in the conversation history as `tool_reference` blocks, leaving the system-prompt prefix as it was. The two features behind this are tool search, which does the discovery, and `defer_loading`, which keeps a tool out of the prefix until then.